An intermittent 400 reading "cannot delete/archive while running." can appear in Claude Managed Agents even though the client has just seen the session go idle. It affects code that calls `sessions.archive()` or `sessions.delete()` immediately after leaving its stream loop. The cause is ordering: `session.status_idle` goes out on the SSE event stream a little ahead of the update to the session's queryable status, which can still say running. This gap is known as the post-idle status-write race.